A site reliability engineer has spent a few minutes refining his roundup of unread Slack, Teams and Gmail messages in Claude Cowork, and he doesn't want to explain it all again tomorrow. He can save the work as a skill of his own, so that the message sweep runs with his standards from then on. First he tells Claude his rules for the task, such as which channels to include and which messages to skip. Then he sends:

```
Make what we've done in this task so far into a skill called /message-sweep.
```

He should review the resulting skill, and save it if Claude hasn't already done so.